**Q: How do I avoid fooling myself when my launch numbers look good?**

Decide in advance what misleading success would look like. Anthropic's "The Founder's Playbook: Building an AI-Native Startup" advises founders to define a false positive for their specific product, meaning a result that resembles product-market fit without being it. The guide's examples are signups without activation, revenue without retention, and initial enthusiasm without repeat usage.

Once the data arrives, the guide says to ask Claude to make the adversarial case against your own traction, with a question like "what would a skeptic say about these numbers?"